**Q: Where does the fraud-review agent log what it decided? Do I need a second database for the audit trail?**

A second database is not needed. The human-in-the-loop fraud-review agent in the MongoDB Atlas cookbook for Claude Managed Agents records its decisions and an append-only audit trail in the same Atlas cluster that it retrieves from. That one cluster is therefore both the agent's system of record and its audit backbone. In the Python notebook, the shared shapers for decision and audit documents live in `tools.py` inside the adjacent `mongodb_on_cma/` package, and the notebook imports `build_decision_doc` and `build_audit_event` from that package:

```python
from mongodb_on_cma import build_audit_event, build_decision_doc
```